**Briefing for a deal lead receiving a `/tabular-review` table**

**Subject.** The `/tabular-review` skill in the corporate-legal plugin (anthropics/claude-for-legal on GitHub) turns a batch of documents into a table of one row per document and one column per data point.

**Status of the content.** The skill's one-screen summary carries a reminder that every cell is a lead, not a finding. Verification is required before a cell informs a rep, a schedule or a memo.

**Sizing the work.** The same summary reports how many documents, columns and completed rows there are and where the output files were written. It counts the `not_present`, `unclear` and `needs_review` cells in each column, which is the verification workload, and it names any column where the normalization pass flagged more than 10% of rows.

**Tracking progress.** In the spreadsheet, every data column has a `Verified` column that starts blank and is marked by the reviewer, so the team can see at a glance what a human has checked. A `_schema` sheet records the column definitions.

**Handling.** The top row is the work-product header taken from `## Outputs` in the plugin config. Alongside it is this distribution note:

> This review is derived from source documents that may be privileged, confidential, or both. It inherits the sources' privilege and confidentiality status — distribution beyond the privilege circle can waive privilege. Store with the matter's privileged files and make distribution decisions deliberately.

**Next decision.** The skill finishes with a decision tree of next steps tailored to what it just produced. Five default branches exist (draft the X, escalate, get more facts, watch and wait, something else), and the skill treats them as a starting point rather than a lock-in. The lawyer chooses the branch.